**I've published protected resource metadata for my MCP server. Does the authorization server need a metadata document too, and in which format does Claude want it?**

It needs one of its own. The protected resource metadata tells Claude which issuer to use, and that authorization server must then serve its own discovery metadata at its `/.well-known/` paths. Either of two formats is acceptable: RFC 8414 authorization server metadata or OpenID Connect Discovery 1.0.

Reachability is also required. The authorization server's host has to be reachable from Anthropic's published egress range, the same IP range that Claude's requests to your remote MCP server come from. If the two servers are on different hosts, check network access for each one separately.